A release engineer wants her deploy script to leave a note in Datadog each time a release finishes. The script has the organization's API key but no application key.

That is enough. The `datadog-api` skill's endpoint reference in Anthropic's claude-tag-plugins repository says `POST /api/v1/events` requires only the `DD-API-KEY` header. The body takes `title`, `text`, `tags`, `alert_type` (`info`, `warning`, `error` or `success`), `priority` (`normal` or `low`), `aggregation_key`, `source_type_name` and `date_happened` in Unix seconds.

```bash
curl -X POST "${DD_API}/api/v1/events" \
  -H "DD-API-KEY: ${DD_API_KEY}" \
  -H "Content-Type: application/json" \
  -d '{"title":"Release finished","text":"Deploy complete","tags":["env:prod"],"alert_type":"success","priority":"normal"}'
```

`${DD_API}` stands for the API host, such as `https://api.datadoghq.com`, and `Content-Type: application/json` accompanies any request with a body.